**One approval rule for the whole agent toolset**

*Do I have to list every agent toolset tool to make them all require approval? Python SDK.*

You don't. In Claude Managed Agents (beta), set `default_config.permission_policy` on the `agent_toolset_20260401` entry, and that permission policy applies to every tool in the toolset. Here `always_ask` makes each call wait for your approval:

```python
agent = client.beta.agents.create(
    name="Coding Assistant",
    model="claude-opus-5-6",
    tools=[
        {
            "type": "agent_toolset_20260401",
            "default_config": {
                "permission_policy": {"type": "always_ask"},
            },
        },
    ],
)
```

The field is named `defaultConfig.permissionPolicy` in the Java and PHP SDKs and `DefaultConfig.PermissionPolicy` in C# and Go. The other policy types are `auto`, where the server decides per call, and `always_allow`, where calls run unchecked.